# Anatomy of gateway.yaml for Claude apps gateway on AWS

Claude apps gateway is a private HTTPS endpoint that developers sign in to through an identity provider (IdP), and it forwards their Claude Code sessions to Claude models. Anthropic's AWS walkthrough, a working example rather than a supported production deployment, configures it with one file, `gateway.yaml`, made of five top-level blocks.

**`listen`** describes the server and what fronts it: `host: 0.0.0.0`, `port: 8080`, a `public_url` such as `https://claude-gateway.internal.example.com`, and `trusted_proxies: [<your-alb-subnet-cidrs>]` for the internal Application Load Balancer (ALB).

**`oidc`** configures OpenID Connect sign-in and is the only Okta-specific block. Microsoft Entra ID takes an `issuer` of `https://login.microsoftonline.com/<tenant-id>/v2.0`, with the `userinfo_fallback` key and the `groups` scope removed.

The other three blocks look like this on Amazon ECS:

```yaml
session:
  jwt_secret: ${GATEWAY_JWT_SECRET}
  ttl_hours: 8

store:
  postgres_url: ${GATEWAY_POSTGRES_URL}
  # readiness_grace_seconds: 300

upstreams:
  - provider: bedrock
    region: <your-region>
    auth: {}
```

**`session`** holds the JWT signing key and `ttl_hours`, the session lifetime. The example uses eight hours, and values closer to 1 tighten revocation.

**`store`** points at the PostgreSQL database on Amazon RDS. The optional `readiness_grace_seconds`, commented out at `300`, lets the gateway keep passing its health check through an RDS failover.

**`upstreams`** names where model requests go, here Amazon Bedrock. An empty `auth: {}` selects the AWS default credential chain, which yields the task role on ECS or the IRSA role on Amazon EKS. The `region` should equal `$AWS_REGION` so that the ARNs in the gateway's IAM policy cover it.